**How to allow a host with a domain entry in Claude Tag**

A domain entry allowlists one hostname for every Slack channel that a bundle applies to, and it attaches no credential. A bundle is a named set of connectors, repositories, domain entries, plugins and instructions. When several bundles apply to a channel, the entries of all of them apply.

Before starting, confirm that the host is called without a key, as a public API is. A host that needs a credential belongs in a connector. Skip any host that a federated connection covers, because an entry for it can make Claude's requests go out with no token.

1. Go to **Organization settings > Claude Tag** and open the bundle's page from the **Bundles** tab under **Claude's access**.
2. Under **What's in it**, click **Add** and choose **Domain**. For a single workspace or channel, open that place's page from the **Channels** tab instead, click **Add** under **Claude's access**, and select **Domain**.
3. In the **Add a domain** dialog, type the hostname in **Domain**. A wildcard is allowed as the leftmost label: `*.example.com` covers subdomains at any depth but not `example.com` itself.
4. Keep **Ports** at `443` unless the service listens on another port.
5. Check the HTTP methods under **Advanced**. The default is **Read-only**, meaning `GET`, `HEAD` and `OPTIONS`. Select **All methods** or **Custom** if the host needs more, such as the `POST` requests that an MCP server or `git clone` sends.
6. To permit only some paths, enter regular expressions such as `^/api/` under **Path patterns (optional)**.
7. Click **Add**.

To let Claude check a vendor's status API at `status.example.org`, enter that hostname in **Domain** and leave the other fields as they are.